`.addUserMessageOfContentBlockParams(toolResults)` sends tool output back to Claude as one user message in the Anthropic Java SDK's beta API. Its argument is a `List<BetaContentBlockParam>` with exactly one `tool_result` per `tool_use` block in the `BetaMessage` named `response`. In this code, `callTool` is the application's own method that runs a tool and returns a result object:

```java
List<BetaContentBlockParam> toolResults = response.content().stream()
    .flatMap(contentBlock -> contentBlock.toolUse().stream())
    .map(toolUseBlock -> BetaContentBlockParam.ofToolResult(BetaToolResultBlockParam.builder()
        .toolUseId(toolUseBlock.id())
        .contentAsJson(callTool(toolUseBlock))
        .build()))
    .toList();

createParamsBuilder.addMessage(response).addUserMessageOfContentBlockParams(toolResults);
```